**Q: Reviewing the Zoom plugin's Windows caption listener before I adapt it. My impression is that it guards against null pointers from the SDK. Does that hold?**

Your impression is right. The Windows Meeting SDK captions example in the Zoom plugin (anthropics/knowledge-work-plugins repository) null-checks the SDK pointers that it uses. Both transcription handlers, `onOriginalLanguageMsgReceived` and `onLiveTranscriptionMsgInfoReceived`, return early when `messageInfo` is null, and they test the message content from `GetMessageContent()` before converting it. The manual caption handler, `onClosedCaptionMsgReceived`, tests `ccMsg`. In `onLiveTranscriptionMsgError`, `spokenLanguage` and `transcriptLanguage` are tested separately, and `onSpokenLanguageChanged` tests `spokenLanguage` too. These excerpts show the guards:

```cpp
if (!messageInfo) return;
if (content) { /* ... */ }
if (ccMsg) { /* ... */ }
if (spokenLanguage) { /* ... */ }
if (transcriptLanguage) { /* ... */ }
```